**Can project tag values be filtered by their first letters?**

*I'm building an autocomplete box over the values of a Claude Enterprise project tag key. Is there server-side filtering, and do I have to worry about upper versus lower case?*

Use the optional `prefix` query parameter of List Project Tag Values. It limits the response to values that start with the text you send, and letter case is ignored, so `prefix=eng` matches both `engineering` and `Engineering`:

```
GET /v1/organizations/apps/project_tag_keys/{project_tag_key_id}/values?prefix=eng
```

The text must be 1 to 256 characters long, so leave the parameter out while the box is empty. Requests for further pages must keep the same `prefix`, or they return `400`. The project tags Admin API is in beta for eligible Claude Enterprise organizations.